Desmond has priced freight quotes for twenty years and knows which oddities in the old software are real policy and which are leftovers. The developers rebuilding the system need his judgment written down somewhere that will affect the work.

The code-modernization plugin for Claude Code has a command for that, `modernize-review`. The plugin extracts business rules from legacy code, and some of those rules are flagged. `modernize-review` records a person's verdict on each flagged rule. The plan, the build and the tests all read those verdicts, so what Desmond decides carries into each of the three. The changelog for version 1.0.0 lists this under the heading "People decide what only they can." Desmond's part is to go through the flagged rules and give a verdict on each.